**If I confirm every step of my Claude API agent, users will hate it. If I confirm nothing, I get nervous. Where's the line?**

Ask of each action whether it can be undone. Reversibility is a useful test for what to put behind user confirmation. Deleting data, sending messages, and calling external APIs are all hard to reverse, so those are the actions to pause on.

Then make the pause possible. Your harness, the code that handles the tool calls Claude emits, can gate an action reliably when the action is a dedicated tool with typed arguments. The same action buried in a bash command shows up as an opaque string. A cleanup agent, for instance, could get a dedicated tool for deleting records, with the harness asking the user before it runs.